**New to this. When a Claude Tag token reaches my gateway, which claims tell me who's calling?**

Look at `sub` and `tenant`. Every token's `sub` claim names one agent in one organization, where an agent is Claude's identity in one Slack channel. For your organization's tokens, it starts with your **Subject prefix**:

```
wimse://identity.anthropic.com/org/<your organization ID>/agent/
```

The `tenant` claim carries the organization ID, the same value that sits between `/org/` and `/agent/` in that prefix. So `sub` identifies both the organization and the agent, while `tenant` identifies the organization. You can copy your exact prefix from the **Connect a gateway** dialog on the **Federated agent access** page.